**Q: How do I get a real random number out of Claude?**

A: Ask it to build a generator instead of asking it to pick. Claude Academy's AI Fluency for Scientists (beta) has you paste this into a new chat at claude.ai:

```
Make a small random number generator and use it to pick a random number between 1 and 10.
```

According to the course, which names no model version, this wording yields an actually random number. Claude writes a short program, runs it and reports the result. The plainer prompt "Pick a random number between 1 and 10." leaves Claude predicting the likeliest answer, which is often 7.